An `@` sign in a Claude model ID, as in `claude-haiku-4-5@20251001`, separates the version from the snapshot date. The Claude API writes the same model as `claude-haiku-4-5-20251001`. Only models before the 4.6 generation take the `@` form, `claude-{name}-{major}-{minor}@{YYYYMMDD}`, since later IDs have no date and keep the Claude API format on the same platform. The platform that uses this separator is Claude Models on Google Cloud (Google managed).